**Q: `usage.iterations` has only a `fallback_message` entry, there is no `fallback` block, and my requested model isn't listed. Bug?**

No, that pattern means sticky routing served the turn. It belongs to server-side fallback, the Claude API beta that retries a refused request on another model. Once a fallback model has answered in a conversation, later requests for that conversation go directly to it, provided they set `fallbacks`.

On such a turn the model you requested doesn't run, so it has no entry and you aren't billed for it. Only the fallback model's rate limits are used, and the top-level `model` field names the model that produced the message. The routing is best effort, so a later turn can still go to the requested model.